Mei is designing a chat interface for a tutoring agent. During long pauses students think the app has frozen, so she hopes to show the agent's reasoning text while they wait.

The beta List Events endpoint for Managed Agents on Amazon Bedrock returns an event that helps with the pauses but holds no text. An `agent.thinking` event indicates that the agent is making forward progress via extended thinking. It is a progress signal, not a content carrier, and has just three fields: `type`, `id` and `processed_at`, the time the thinking was produced.

```
GET /anthropic/v1/sessions/{session_id}/events?types[]=agent.thinking
```

Mei can use these events to drive a "still working" indicator, but she cannot display reasoning from them. The agent's response in the conversation comes in `agent.message` events.